A volunteer developer for a community theater has registered scripts as resources (data reached by URI) on an MCP server running v1 of the TypeScript SDK. His question is what to do inside the handler once an address arrives, and what to do when the address is malformed.

In the Node/TypeScript guide of the mcp-builder skill in Anthropic's anthropics/skills repository, written for projects already on SDK v1, the handler pulls the parameter out with a regular expression. A URI that fails to match causes an "Invalid URI format" error. A matching one leads to loading the document:

```typescript
async (uri: string) => {
  const match = uri.match(/^file:\/\/documents\/(.+)$/);
  if (!match) {
    throw new Error("Invalid URI format");
  }

  const documentName = match[1];
  const content = await loadDocument(documentName);

  return {
    contents: [{
      uri,
      mimeType: "text/plain",
      text: content
    }]
  };
}
```

The result is a `contents` array whose entry carries `uri`, `mimeType` and `text`.